**We bring our own TLS cert. What do I check before rolling out a corrected MCP tunnel domain?**

Start with the certificate itself. On a Claude Enterprise MCP tunnel that uses your own server certificate, check the certificate against the correct domain before deploying a corrected domain or ID. If any check fails, renew the server certificate for that domain.

Docker Compose installs need one more check. From the deployment directory, print the names in each host's certificate and compare them with the correct domain:

```bash
sudo openssl x509 -in data/tls.crt -noout -ext subjectAltName
```

Do this for every host before applying the change. Research preview tunnels in claude.ai can follow this procedure only on release 3.0.0 or later.